One developer maintains two Claude apps: a wedding-toast writer with a dozen example requests, and a product-description generator with 200. He wants one rule for which examples to set aside while tuning, and plans to copy the same layout to both.

The `/claude-api hillclimb` workflow makes that layout depend on case count: choose the lightest structure that gives a trustworthy held-out number, meaning a score from cases that the analyzer (which reads transcripts to propose changes) never read. The default is train/test. A small set like the toast writer's, or a cross-case metric such as ranking, isn't split: every case is scored each round with extra reps (repeat runs), and scores are labelled directional. At about 150 or more cases, a third validation slice can pick the winning round while test waits until the end. That slice is optional, and for most evals it isn't worth the bookkeeping.